Claude Haiku 5.5 is Anthropic's fastest and least expensive model, as described by the company on November 12, 2026. It is built for quick lookups and for high-volume work such as writing summaries and sorting data. Haiku 5.5 is the first Haiku model with effort controls, which let a user ask for a more careful pass before switching to a larger model. Anthropic says it is best suited to short, narrowly scoped tasks and advises changing to Claude Opus 5.5 for longer analysis.